Pinning down where tokens are wasted

Tomás leads a three-person software team and suspects that their Claude usage is wasteful, but he cannot say how. The prompts might be too long, the replies might be too long, or cached content might rarely be reused. He wants a check that names the problems.

The `token-efficiency-audit` component of the Token Efficiency Audit plugin, in the Claude marketplace, addresses that question. The plugin's listing says that the component runs a comprehensive token-efficiency audit on Claude usage patterns. By the listing's account, it identifies three kinds of problem: input/output token waste, context-window inefficiency and low cache-hit rates. It also surfaces 11 standard optimization patterns.

His guesses about long prompts and replies correspond to input/output waste, and his caching guess to cache-hit rates. Tomás gets the component by choosing "Add to Claude" on the plugin's marketplace page.